**Limits of the basic five-step RAG implementation**

The basic five-step RAG (retrieval-augmented generation) implementation in the Claude Academy course "Claude with Google Cloud's Vertex AI" covers the core workflow: chunking text by section, embedding each chunk as a numerical vector, storing the vectors, embedding the user query, and searching for relevant chunks. It still leaves room for improvement. In real-world applications, there are scenarios where this basic approach may not work as expected, and those can call for refinements.